**Suppose two or three integration routes would all do the job. What are the tiebreakers?**

The build-connector skill in Anthropic's Small Business plugin lists five priorities for choosing when several build paths work, each with a reason:

- **Fewest moving parts**, since every component can break unmonitored.
- **Nothing to maintain**, because the owner cannot debug it and will not pay someone to.
- **Fails loudly**, as the skill considers silent failure worse than no connector.
- **Read-only where possible**, because narrower access means smaller consequences.
- **No per-task cost**, unless the owner has agreed to it.

The last one is relevant to Zapier, which bills per task.